`spinnerVerbs` is a Claude Code setting that changes the words on the spinner. During a turn, the spinner cycles through verbs such as "Accomplishing", "Architecting", or "Baking", and this key lets you add verbs of your own to that rotation or swap the built-in list for yours. The key works in every settings file: user (`~/.claude/settings.json`), project (`.claude/settings.json`), local (`.claude/settings.local.json`), or the managed settings an organization deploys. It has no value by default, and in that state Claude Code shows its built-in verbs.

```json
{
  "spinnerVerbs": {
    "mode": "append",
    "verbs": ["Pondering", "Crafting"]
  }
}
```